A consultant named Dario looks after Claude for three clients who all sign in with Google Workspace: a law practice on a Team plan, a manufacturer on an Enterprise plan, and a software studio with a Console organization. He has read about logins failing because Google sends one address when creating seats and another at sign-in, and he wants to know which clients could be hit.

That failure is the Google Workspace SSO/SCIM email mismatch, where SCIM (automatic seat provisioning) and SAML SSO (single sign-on) send Claude different emails for the same person. It applies to Enterprise plans and Console organizations that use SCIM provisioning. The manufacturer and the studio are therefore worth checking if they provision through SCIM. The law practice can be ruled out for this scenario, because Team plans don't have SCIM provisioning.